**My instinct is to clean up the transcript before the fallback call so that `model_binding_mismatch` goes away. Which parts do I rewrite?**

None of it. Under Claude's preserved thinking, `model_binding_mismatch` means that the receiving model cannot read `thinking` blocks produced earlier by another model. It is not a history edit, so changing the history does not fix it. Send every model the same `messages`. There is one exception: leave out `role: "system"` messages for a model that rejects them. In Python, that is the only branch you need:

```python
def messages_for(messages, rejects_system_messages):
    if rejects_system_messages:
        return [m for m in messages if m["role"] != "system"]
    return messages
```

Thinking blocks stay in place on the switch. What remains is a routing decision about which model should handle the conversation.